# Porting notes: rewriting a Python poller loop in another SDK

The mid-level work poller yields work items from the queue of a self-hosted Claude Managed Agents environment. Teams that prototype an orchestrator in Python can carry it to Go or TypeScript, provided they translate the constructor, the option names and the iteration style.

**Constructor.** The Python call is `client.beta.environments.work.poller(...)`. Its Go counterpart is `environments.NewWorkPoller(ctx, client, environments.WorkPollerOptions{...})`. In TypeScript, import from `@anthropic-ai/sdk/helpers/beta/environments` and write `new WorkPoller({client, environmentId, environmentKey, autoStop})`.

**Options.** Each Python keyword has a matching field in Go's `environments.WorkPollerOptions`:

| Python keyword | Go field | Meaning |
|---|---|---|
| `environment_id` | `EnvironmentID` | environment to poll |
| `environment_key` | `EnvironmentKey` | that environment's key |
| `block_ms` | `BlockMs` | 1 to 999, or non-blocking |
| `reclaim_older_than_ms` | `ReclaimOlderThanMs` | takes back items leased to a dead worker |
| `drain` | `Drain` | finishes when the queue is empty |
| `auto_stop` | `AutoStop` | posts a stop signal after the iterator exits |

**Values.** Python requests non-blocking polling with `block_ms=None`, which Go spells `BlockMs: param.Null[int64]()`. A Python setting of `block_ms=5000` is outside the valid range and should be corrected rather than ported. `reclaim_older_than_ms=2000` becomes `ReclaimOlderThanMs: param.NewOpt[int64](2000)`, and `drain=True` becomes `Drain: true`. Where the launched container owns the stop call, `auto_stop=False` becomes `AutoStop: param.NewOpt(false)`.

**Iteration.** Async Python consumes the poller with `async for work in ...`. Go code advances with `poller.Next()`, reads the item with `poller.Current()` and checks `poller.Err()` for a failure.